**Q: As a controller, I care about reporting and controls more than booking entries. What do the reporting, flux and SOX commands in Anthropic's Finance & Accounting plugin produce?**

Three slash commands in the plugin, which Anthropic hosts in anthropics/knowledge-work-plugins, serve that side of the job.

`/income-statement` produces a profit and loss statement (P&L) with period-over-period comparison and variance analysis. `/variance-analysis` handles variance or flux analysis, decomposing variances into their drivers and supplying narrative explanations and waterfall analysis. `/sox-testing` supports SOX (Sarbanes-Oxley) compliance testing by generating sample selections, testing workpapers and control assessments.

Before any of these outputs are used in financial reporting, regulatory filings or audit documentation, the plugin's README says qualified financial professionals should review them.